**Where 2026-10-21 goes in a Code Artifacts request**

The date `2026-10-21` is the version value in the example request that lists Code Artifacts through the Claude Compliance API. It is sent as an HTTP header, not as part of the URL or as a query parameter. With curl the argument reads:

```bash
-H 'anthropic-version: 2026-10-21'
```

So when reproducing Anthropic's sample call to List Code Artifacts at `GET /v1/compliance/apps/code/artifacts`, the header that takes this date is `anthropic-version`.